**Questions and answers: judging whether the On-Call Kit is working**

*How can a team evaluate Anthropic's On-Call Kit (anthropics/oncall-kit) without relying on it?*
It starts in shadow mode. During that first stretch, Claude posts diagnoses to a separate review channel, and humans handle incidents exactly as they did before.

*How many weeks does shadow mode last?*
No fixed number of weeks ends it. The team graduates the kit once it clears the accuracy bar set in `eval/replay.md`.

*What counts as success on a single incident?*
Every diagnosis has to carry evidence links, and the human cross-examines it. Within the hour, the metrics either come back to baseline or fail to.

*How is a whole playbook tested?*
The second level in `eval/replay.md` replays held-out historical incidents and grades the results. Any substantial change to a playbook calls for running the replay again.

*Which numbers should be tracked over time?*
The kit names three: agreement rate, time-to-first-response and escalation rate.

*After graduation, does Claude run incidents?*
It does not, because the kit is not an incident-management framework. The team's existing process continues to govern severity levels, incident command and stakeholder communications. The kit plugs into that process through `ONCALL.md`, its policy file, which links to the team's own. At no stage does the kit run an incident or speak to stakeholders beyond the channel.